For Claude Opus 5.6, Anthropic charges $4 per million base input tokens and $20 per million output tokens, and Claude Opus 5.5 has the same prices. Prompt caching on both models costs $5 per million tokens for writes to the 5-minute cache, $8 for writes to the 1-hour cache, and $0.20 for cache hits and refreshes, which are reads of a cached prefix. Each of these USD rates is lower than the matching rate on Claude Opus 5 and earlier Opus models.